**Q: I've written bash scripts for years, so I used `$1` for the first argument in my Claude Code skill. It keeps giving me the second one. Bug?**

No bug: Claude Code skills count arguments from zero. In a skill's `SKILL.md` content, `$ARGUMENTS[N]` selects a single argument by 0-based index, and `$N` is shorthand for it. `$0` (or `$ARGUMENTS[0]`) is the first argument and `$1` (or `$ARGUMENTS[1]`) is the second.

Your quoting habits do carry over, because indexed arguments follow shell-style quoting. Wrap a multi-word value in quotes to keep it as one argument:

```text
/my-skill "hello world" second
```

With that invocation, `$0` becomes `hello world` and `$1` becomes `second`. Switch your first-argument placeholder to `$0`.